**Will I get an error if the final block can't be cached?**

*With top-level `cache_control` on the Claude Messages API, I expect an exception when the end of my prompt isn't a valid cache target. Should I catch one?*

An ineligible last block raises no error. That top-level field enables automatic prompt caching, in which the system picks the breakpoint (the end of the cached prefix). If the last block doesn't qualify as a target, the system silently steps backward until it reaches the nearest eligible block and uses that one.

Should no eligible block turn up at all, caching is skipped for the request. So a successful response doesn't prove that anything was cached. In the Python SDK you can inspect usage with `print(response.usage.model_dump_json())`.